# Reply to a department lead about the project and connector report

Thanks for flagging the differences between the two versions of the Claude usage report. All three trace to changes in the Claude Enterprise Analytics API in late November 2026.

**Connector rows that were blank now have values.** The Get Connector Usage endpoint had been leaving connector users out of two fields, `individual_auth_distinct_user_count` and `managed_auth_distinct_user_count`. The gap affected chats reached by the session counting change, which redefined when a chat counts as a session. A fix went live on November 23, 2026. For most organizations the fields now take in most of those users, so values can rise and `null` can turn into a number. Data from November 19, 2026 (UTC) onward is affected, which is why our rerun changed, and older days were not recounted.

**Your project shows more people.** We build that table from List User Activity filtered by `project_id`. A project fix scheduled for November 24, 2026, meant the filtered results can include more users, a later `last_activity_date`, and higher `message_count` and `distinct_conversation_count`. Please do not expect the filtered chat `message_count` to stay below the unfiltered one. Without the filter, some of those messages land in `chat_cowork_unified_metrics.sessions.message_count`.

**Your team's newest projects were absent.** The classic project usage endpoint reports only classic projects. Reporting for the new projects experience began on November 30, 2026, in beta for Claude Enterprise organizations, and gives daily usage at `GET /v1/organizations/analytics/projects`. The next report adds a tab from that endpoint.